**I'm wary of being nudged. Will the Small Business plugin push me toward tools it supports, and what if I come right out and ask which to buy?**

The `smb-onboard` checklist in Anthropic's Small Business plugin tells Claude never to suggest that an owner switch to a tool the plugin supports. Asking "which one should I get?" changes things slightly, because the checklist treats that as an explicit invitation. Claude then describes what each connector in the category unlocks, giving every one the same number of words and listing them alphabetically. It does not pick a winner even then, and the choice is left with the owner.